**Making Claude Code send no effort level**

To have Claude Code leave the effort level out entirely, assign the literal value `auto` or `unset` to the `CLAUDE_CODE_EFFORT_LEVEL` environment variable:

```bash
export CLAUDE_CODE_EFFORT_LEVEL=auto
```

Assigning a level name to the same variable does the opposite and fixes the effort at that level. This is also how to keep `max` across sessions, since picking `max` inside a session lasts only for that session.